A translation agency's login server can verify signatures and expiry, but it has no way to restrict which tool server a caller asks for. The administrator wonders whether that gap matters, since only in-house agents will call.

It does matter for workload authorization grants, the signed JWTs that a self-hosted Claude Managed Agents deployment trades for access tokens. The deployment's users create the agents and choose the MCP server, the scope, and the tenant (`aud_tenant`). The OAuth authorization server therefore has to make every check on each request: signature, `typ`, `aud`, `exp`, `jti`, agent identity, `resource`, and `scope`.

A server that can't make one of them must not accept grants, with Keycloak and its dedicated setup guide as the one exception. Grants are also off the table when the authorization server or the MCP server serves several tenants. In either case, the deployment's operator first asks their Anthropic account team.